Every tool on a server broke when a `$ref` schema lacked `type: object`, a bug tracked as issue #2455. Users were also confused by output that arrived unexpectedly wrapped as `{"result": ...}`, tracked as issue #2421. Both problems grew out of how the FastMCP Python SDK worked around the object-only schema restriction in the Model Context Protocol (MCP), and both are named in SEP-2106 (created 2026-01-06, status Final).